**Before cutting off remote MCP access, check batches and agents**

An admin planning to stop remote Model Context Protocol (MCP) use across an organization should expect effects in two places besides ordinary Messages API requests. Sessions in Claude Managed Agents lose the use of MCP servers. Jobs sent through the Message Batches API are hit per request, with every request that carries `mcp_servers` ending as `errored`. A single switch on the Claude Console's **Capabilities** page causes both outcomes, and its name is **Allow access to the MCP connector**. It is on by default, and MCP clients that developers run themselves are outside its reach.